**Reference card: removing slash commands from Claude Code**

Claude Code offers one environment variable per command that you might want to take away. All of them use the value `1`.

| Command | Variable |
|---|---|
| `/feedback`, `/bug`, `/share` | `DISABLE_FEEDBACK_COMMAND` |
| `/doctor`, `/checkup` | `DISABLE_DOCTOR_COMMAND` |
| `/login` | `DISABLE_LOGIN_COMMAND` |
| `/logout` | `DISABLE_LOGOUT_COMMAND` |
| `/usage-credits` | `DISABLE_EXTRA_USAGE_COMMAND` |
| `/upgrade` | `DISABLE_UPGRADE_COMMAND` |
| `/install-github-app` | `DISABLE_INSTALL_GITHUB_APP_COMMAND` |

**Feedback.** Besides the three commands, this variable disables Claude-drafted feedback. `/bug` and `/share` are covered because they report through the same path as `/feedback`, and in versions before v2.1.212 they were simply its aliases. `DISABLE_BUG_COMMAND` is the earlier name for the variable and remains valid.

**Doctor.** `/doctor` is the setup checkup skill, and `/checkup` is its alias. Managed deployments hide them so that users don't start setup diagnostics inside a session. Running `claude doctor` from the terminal still works.

**Login and logout.** When API keys or `apiKeyHelper` supply authentication from outside the session, hiding `/login` is useful. `/logout` has its own variable, so set both to remove the pair.

**Purchases.** `/usage-credits` is how users buy additional usage past their rate limits, and `/upgrade` is hidden independently of it.

**GitHub app.** On Amazon Bedrock, Google Cloud's Agent Platform or Microsoft Foundry there is nothing to do, because `/install-github-app` is hidden on those third-party providers already.

```bash
export DISABLE_DOCTOR_COMMAND=1
export DISABLE_UPGRADE_COMMAND=1
claude
```